# Code Review: Team Spend Script for `user_cost_report`

The script under review calls the legacy Claude Enterprise endpoint `GET /v1/organizations/analytics/user_cost_report` with a `read:analytics` key and totals the parsed rows in Python.

```python
params = [
    ("starting_at", "2026-09-01T00:00:00Z"),
    ("group_by[]", "rbac_group_id"),
    ("group_by[]", "claude_tag_user_id"),
]
# rows is the "data" array of the JSON response
total_usd = sum(int(r["amount"]) for r in rows)
```

**Comment 1: incompatible grouping.** `claude_tag_user_id`, the Slack user ID for Claude Tag (Claude in Slack) usage, cannot be grouped together with `rbac_group_id`, and it cannot be used alongside the `rbac_group_ids[]` filter either. Send two separate requests.

**Comment 2: double counting.** RBAC groups (teams) follow any-membership semantics. Someone in three groups contributes their full usage to all three groups' rows, so the named-group rows overlap and their sum can exceed the organization total. Get the true total by running the same query without `group_by[]`. Also handle a null `rbac_group_id`, which is the single unassigned row for users who were in no group on that UTC day.

**Comment 3: units and parsing.** `amount` is a string in fractional cents, so `int()` fails on a value with a decimal part and the result is not in dollars. It is post-discount and pre-credit; the pre-discount list price is in `list_amount`, also in fractional cents. `currency` is currently always `"USD"`.

```python
from decimal import Decimal

# ungrouped_rows: all pages of the same query without group_by[]
total_usd = sum(Decimal(r["amount"]) for r in ungrouped_rows) / 100
```

**Comment 4: reuse the ID as returned.** `rbac_group_id` is populated only when it is in `group_by[]`, and it arrives in the tagged `rbac_group_...` spelling that the activity resources also use. A team thus has one ID across resources, and the value can go straight into `rbac_group_ids[]`.